A policy analyst at a think tank regularly asks tangled, multi-step questions and is researching what AI search companies reserved for subscribers. He wants to know what a paying customer could get that a free user could not.

At Perplexity, the conversational answer engine, Anthropic's customer story describes the difference in terms of models. Paid users were offered a choice between two: Claude 3 Opus and Claude 3.5 Sonnet. The story says these models catered to people who require the most advanced reasoning capabilities and want top performance, and that offering them gave paid users a more premium experience. Perplexity's free tier, by contrast, used Claude 3 Haiku.